**Seeing how the pieces fit together**

Priyanka, a backend developer, has tried individual pieces of Claude Code configuration: a hook here, a settings change there. What she lacks is a picture of how someone puts all of it together for a real working day.

The GitHub repository anthropics/claude-code-playground has a directory for that, `claude-code/workflows/`. It holds end-to-end personal Claude Code setups. Each one shows how one person, or one workflow, combines `CLAUDE.md`, settings, hooks, skills, subagents and habits to get real work done. Sibling directories such as `hooks/`, `claude-md/` and `settings/` each cover one kind of setup, while `workflows/` shows the combination.

Priyanka should keep one caveat in mind. Like the repository's other Claude Code setups, these are personal setups shared as-is, not recommendations, so each shows how a particular person or workflow uses Claude Code.